The install is finished. A university library's developer has linked Claude to the catalog's MCP server, requests are flowing, and the credential used during installation is still sitting in a shell history. He plans to leave it active in case he needs it later.

For an MCP tunnel in Claude Enterprise, the step after setup is to revoke the setup token. This applies to both install methods, Helm and Docker Compose, and each has its own revocation procedure.

The reason is what the setup token allows in combination. A tunnel has two kinds of token, and the other one, the connect token, authenticates the tunnel client's outbound connection. An attacker who holds both can add their own certificate authority (CA), run a proxy that Anthropic trusts, and read the library's requests, OAuth tokens included. Revoking the setup token after installation removes that leftover credential from use.